**I've got the token. What does request two look like?**

*My Claude API turn paused and returned a resumption token. I'm not using the SDK helper, so how do I assemble the follow-up?*

Start from the same request you sent before and make two changes. Add an assistant message holding the complete blocks from the paused response's `content`, and put the token in the `resumption` parameter.

Leave out everything in `incomplete_content`. With Resumable Messages (beta, header `resumption-2026-10-08`), the API replays incomplete blocks itself when the turn resumes. So if the paused response had a finished `thinking` block and a half-written text item, your assistant message contains the thinking block only.